Before signing off a colleague's 40-page stock report, a reviewer wants a short list of things to test, especially whether the figures agree with the spreadsheet.

The initiating-coverage skill in Anthropic's equity-research plugin (anthropics/financial-services repository) ends Task 5, Report Assembly, with a final verification of six items. Four are counts: 30-50 pages, 10,000-15,000 words, 25-35 embedded charts and 12-20 tables. The fifth is that all citations are clickable hyperlinks. The sixth is that the numbers match the financial model exactly. That model is the Excel workbook from Task 2, with valuation tabs added in Task 3, and the report's tables are extracted from it. The reviewer can use the same list: count the elements, click the citations, and compare figures against the workbook. The repository leaves responsibility for verifying outputs with the user.